Payhawk describes itself, in its Claude marketplace listing, as an AI-native spend management platform. It says that it orchestrates global money across Cards, Expenses, Travel, Accounts Payable and Procurement. By its own account, Payhawk provides a global money account on top of a company's ERP, combined with agents that enforce rules, policies and budgets on every payment.